The Descript plugin for Claude lists drive, project and job tools in addition to its editing and export tools. Descript is a video and podcast editor that users direct from Claude, and its Claude marketplace page names these eleven:

```
search_drive
list_projects
get_project
list_folders
get_drive_info
open_descript
wait_for_job
list_jobs
cancel_job
report_upload_status
send_feedback
```